**Got a `tool_use` named `wait` with `input: {}`. Truncated response?**

*My parser flagged it as malformed, and there was text before it too.*

The response is fine. With async tools on the Claude Messages API, Claude can call the wait tool through a normal `tool_use` block with an empty input, and a `text` block can come first in the same assistant message. For example, `claude-opus-5-6` can respond like this after a running result for `run_tests`:

```json
{ "role": "assistant", "content": [
  { "type": "text", "text": "The tests are running." },
  { "type": "tool_use", "id": "toolu_02", "name": "wait", "input": {} }
] }
```

Your application leaves this call unanswered until the slow work finishes, and no request stays open meanwhile. Handle it in your own loop. The SDK's tool runner answers a wait call with an unknown-tool error such as `Error: Tool 'wait' not found`.